The approval button is designed and the copy is written for a farm-equipment maintenance assistant, whose dealers will cover their own Claude usage. The developer has registered an OAuth app in the Claude Console and wants to know what else the app needs before a dealer can be connected.

This is Linked billing, in beta on the Claude API: a customer approves the app, and requests are then billed to the customer's Claude organization. An app set up for it needs three things:

- **Client authentication** for the app.
- **An operator service account**, the developer's own service account, which the back end uses to send requests that bill customers.
- **A default workspace.**

All three belong on the checklist ahead of the first link attempt, along with a test customer organization and a test user who approves for it.